**A video render tool of mine takes several minutes. Must the agent sit and wait, or can it get on with the captions meanwhile? I'm on Claude Managed Agents.**

It can carry on if you use async tools, which are part of the Claude Managed Agents beta (beta header `managed-agents-2026-04-01`). The agent writes short scripts and makes its tool calls from them. While a call such as your render stays open, the agent can keep working and can respond to your messages.

Your side has two jobs. Turn async tools on when you create the session, by setting `async_tools` to `{"type": "enabled"}`. Then keep an event stream open and answer each tool call when that call's event arrives. The agent's model has to support async tools, and the feature can add runtime and token costs.